**My images are labeled in YOLO format, and a teammate keeps another set on Hugging Face. I'm assuming the FiftyOne plugin for Claude can load both?**

That assumption holds. The core data skills of the FiftyOne plugin, listed in the Claude plugin marketplace, import datasets from local directories or from Hugging Face Hub. YOLO is among the supported formats, together with COCO, VOC, KITTI and more. The same group of skills can also export datasets to popular formats. An example import prompt from the plugin's listing is "Import my dataset from /path/to/data into FiftyOne". These are dataset operations, so the FiftyOne MCP Server (`fiftyone-mcp`) has to be running.